**Making a rule hold on unattended Claude Code runs**

An instruction like "always format after editing" in CLAUDE.md is only a request, and on a long run with no one watching, "usually followed" is not enough. Guaranteeing the behavior means putting it in code that executes at a set moment in the loop and cannot be skipped. Claude Code calls this a hook. Expect a little initial setup work; the return comes the first time it stops a problem during a session you were not monitoring.